Removing pieces of the standard interface from a full-page Zoom meeting is possible for the invite button (`disableInvite`), the record button (`disableRecord`), the call out option (`disableCallOut`), the join audio option (`disableJoinAudio`), the "Share tab audio" checkbox (`hideShareAudioOption`), the audio/video preview (`disablePreview`) and PiP mode (`disablePictureInPicture`). A deprecated flag, `disableZoomLogo`, takes away the Zoom logo. All eight are booleans that default to false, and in Client View of the Zoom Meeting SDK for Web they are options of `ZoomMtg.init()`.